**Q: I'm writing a validator that checks our `messages` array before it goes to the Claude Messages API. Which role-order rules should it enforce?**

Check the first entry: it has to have the role `user`. Don't add a check for strict user/assistant alternation, because that would reject requests the API accepts. When two messages with the same role sit next to each other, the API combines them into a single turn. This list is valid:

```python
messages = [
    {"role": "user", "content": "Here is my draft paragraph."},
    {"role": "user", "content": "Please tighten it."},
]
```

A list whose first entry is an `assistant` message breaks the rule, so your validator should flag it. If you use mid-conversation system messages, let `role: "system"` entries through later in the list; they are allowed on supporting models.